**What are the different roles AI can play in creative work, according to Claude Academy?**

Lesson 7 of the Claude Academy course "AI Fluency for Creative Work" answers this. The lesson is titled "AI roles as Delegation outcomes", and it names five common outcomes that a Delegation decision tends to produce: No AI, Consultant, Tool Builder, Co-Creator and Medium. No AI counts as one of the five, so choosing to leave AI out is treated as an outcome of the decision in its own right. The lesson groups the five by one test, which is whether AI-generated material appears in the final work that the audience encounters.